**Finding out at launch that a tool needs a login**

With seven external tools configured, site reliability engineer Anneke has a ritual: she opens the server list at the start of each Claude Code session to see whether any login has lapsed.

Claude Code does this discovery for her. When one or more configured MCP servers (tools connected through the Model Context Protocol) need authentication, it shows a startup notice, so she doesn't have to open `/mcp` to find out. The notice counts only servers she can sign in to from Claude Code.

Version matters if she compares numbers with a colleague on an older install. Before v2.1.218, the notice also counted claude.ai connectors that weren't connected in claude.ai, and those can be connected only from claude.ai settings.

The notice announces each server once, so `/mcp` remains the place to see every server still waiting for sign-in.